A client that deletes a project or an issue in the Canopy app gets back an object with a boolean `success` field, not the removed project or issue. The response shape is written inline in Zod instead of pointing to `ProjectSchema` or `IssueSchema`:

```typescript
z.object({ success: z.boolean() })
```

The routes that use it are `deleteProject` (DELETE `/projects/:id`) and `deleteIssue` (DELETE `/issues/:id`) in `shared/src/endpoints.ts`, the route map given by the Canopy build plan in the archived anthropics/riv2025-long-horizon-coding-agent-demo repository.